**Azure Key Vault route: a second tag and three return values**

Azure Key Vault keys for an Enterprise Frontier Safeguards (EFS) customer on Claude Platform are built from Anthropic's Azure customer-managed encryption key (CMEK) guide, with one addition. Where the guide adds the organization tag, the customer also adds `anthropic-efs-user-profile`. Its value is the user profile ID with capital letters preserved, so `uprof_011CZkZCu8hGbp5mYRQgUmz9` goes in unchanged. The customer then sends the platform company the vault URI, the key name and the tenant ID.